A Claude API fallback model that lacks fast mode drops to standard speed if fast mode was asked for on the request itself. Asking for it explicitly in that model's own entry is an invalid value, and the API answers with a 400 error. So leave it off such entries:

```json
{"speed": "fast", "fallbacks": [{"model": "<model with no fast mode>"}]}
```

The drop to standard speed is the same in both server-side fallback betas, `server-side-fallback-2026-06-01` and `server-side-fallback-2026-07-01`. The field involved is `speed`.